A user begins a research task on a laptop, shuts the lid, redirects the work later from a phone, and collects the result on the web. Progress continues throughout because the session runs remotely and is tied to the person's Claude account, along with its files. This is how sessions in the cloud work in Claude Cowork, Anthropic's agentic product on paid plans, across the desktop, web and mobile apps.